**Canvas API in the Zoom Video SDK for Linux**

The Canvas API, through which the Zoom Video SDK draws video for an application on Windows and macOS, does not exist in the Linux SDK. This comes from the Linux Video SDK guide of the Zoom plugin, kept in the partner-built folder of Anthropic's knowledge-work-plugins repository, which marks the gap as critical. Linux offers just one way to get video on screen: the Raw Data Pipe, which hands the application YUV420 frames. A Linux developer must therefore write the rendering code personally.